"We'll load a practice key today and put the real one beside it next month," proposes the systems administrator at a landscaping franchise whose staff use Claude Enterprise for quotes and planting plans.

Claude Enterprise has no second slot. With customer-managed encryption keys (CMEK), where a key from your own Google Cloud KMS account protects your Claude data, an Enterprise organization takes one key only. That key applies to the whole organization, and adding it turns off or changes some features for every user. The add can't be undone, so the practice key would become the permanent key.

The rehearsal belongs in a separate organization. In the real one, an Owner or Primary Owner should first learn which features turn off or change, then add the intended key under **Encryption keys** on the Data and privacy page in claude.ai.